**Questions and answers on Claude Code 2.1.322 and 2.1.323 for organizations**

Claude Code is Anthropic's agentic coding tool. These answers cover three changelog announcements about speed, cost and session records.

*Which release brought fast mode to Vertex, and where does it work?*
Claude Code 2.1.322 added it. The regions named are global, us and eu.

*What happens if Vertex refuses fast mode?*
Claude Code falls back to standard speed.

*How can an admin export what Code Review costs?*
The 2.1.323 changelog announced a Download CSV button in Code Review admin settings. It exports review costs per repository.

*What choices does that export offer?*
Costs can be exported by month, by week or by day. The export can cover a single repository, a single GitHub organization or all. An admin could, for example, download weekly costs for one GitHub organization.

*Can Claude Tag sessions be read through an API?*
The 2.1.323 changelog announced that Claude Tag sessions started in Slack were added to the Compliance API. Through it, the sessions can be listed and their transcripts read.

*What conditions apply to that Compliance API access?*
Three are stated. It covers sessions started in Slack, it is offered on Enterprise plans, and it was announced as a beta.